Kwame is still sanding the prototype of a walnut phone stand. He has not written a title or description yet, and he wants to know what vocabulary shoppers use before he commits to any wording.

That early stage is what the find-keywords skill covers. It belongs to Keyword Research for Etsy, a plugin in the Claude marketplace, and it finds Etsy keywords and tag ideas for a product. It is meant for research done before writing a listing, or without writing one at all, so Kwame needs no draft to start. One condition matters: estimated searches and competing listings come with the ideas when the user is signed in. If Kwame wants those numbers beside each phrase for his stand, he should sign in first, then describe the product and ask for keyword ideas.